The developer of a real-estate listing assistant connected a property-data MCP server to a saved lookup helper. She then wrote the coordinator's prompt as if the coordinator could query that data directly, and found it had no such tools.

In a multiagent session of Claude Managed Agents (beta), MCP servers are agent-scoped. Every agent definition declares its own servers and tools, so a lead agent has no access to a server that only its subagent declares. She can have the coordinator delegate lookups to the helper, or declare the server in the coordinator's own definition.

The second choice reaches further. An inline agent, one that is unsaved and defined when work is handed out, has no definition of its own. It uses the MCP servers and tools of the agent that the session runs, so it would get the property data too.